**The product line grew and so did our label list, now 24 intents. The classification prompt we send to the Claude API is a monster. Alternatives?**

At 20+ intent categories, consider cascading routing, in which a ticket passes from a broad classifier down to narrower ones. It takes two steps:

1. Arrange your intents in a taxonomic tree, with broad groups at the top and specific intents beneath them.
2. Build a series of classifiers at every level of that tree.

The top classifier might choose among Technical Issues, Billing Questions and General Inquiries, with a sub-classifier under each to refine the result. This tackles the cause of your bloat, since more classes require more examples. Running multiple classifiers can add latency, so Anthropic recommends Haiku, the fastest model, for this design.